A long-lived ticket-booking backend in PHP talks to the Claude API through its own HTTP wrapper and has never adopted the Anthropic SDK. The team traces bookings with OpenTelemetry and wants Claude's side of each request linked to the booking that caused it, without rewriting the wrapper.

For raw HTTP or any other client, the link is made through request headers. A span is the record of one traced operation, and trace context is the information identifying the active span and its trace. Injecting that context into the headers of the outgoing request connects the Claude API spans to the team's own trace:

```php
use OpenTelemetry\API\Trace\Propagation\TraceContextPropagator;

TraceContextPropagator::getInstance()->inject($headers);
```

The variable `$headers` holds the request headers that the wrapper is about to send. Since the active span's context is what gets injected, the line runs while the booking span is active.